Residents booking picnic shelters through a parks department's assistant sit through quiet stretches while it checks site after site. The developer would like to slip in a one-off "say what you're doing" mid-run, but the environment where this assistant runs doesn't offer instructions that expire on their own.

The Claude API feature in question is the turn-scoped system message: a `messages` entry with `"role": "system"` and `"clear_at": "next_user_message"`, in beta under `mid-conversation-system-clear-at-2026-08-21`, which applies until the next user message. Where it is available, a loop can send a reminder after several silent tool-calling steps.

Where it isn't, the fallback is the system prompt. The developer adds a standing line there asking Claude for regular updates during long turns. Anthropic's guidance on keeping users informed during long turns has wording for Claude Fable 5.2.